Claude Science agents, once Anthropic's research app is installed, can be pointed at any local folder, including FASTQ files, AnnData objects and Seurat objects. They connect natively to S3, GCS, GitHub and institutional literature access. Conda and pip environments are managed per specialist. Sessions, kernels and artifacts persist across reboots.